With the MCP connector, a server's tool list can differ between two requests, and the effect on preserved thinking (the checking of replayed thinking blocks against the earlier conversation) depends on the model. For Claude Fable 5.2 thinking blocks the changed list counts as an edit. For Claude Fable 5.1 and Claude Opus 5.5 blocks it does not. Any model with preserved thinking still calls for a precaution: test the integration, or pin the MCP server's tool list where pinning is supported.